**How do I update a user profile on Claude Platform on AWS?**

*I've got the `api.anthropic.com` call with a bearer API key. What changes on Claude Platform on AWS?*

The host and the authentication change. The beta Update User Profile request goes to a regional `aws-external-anthropic` URL, is signed with AWS SigV4, and carries a session token and a workspace ID in headers:

```bash
curl https://aws-external-anthropic.$AWS_REGION.api.aws/v1/user_profiles/$USER_PROFILE_ID \
    -H 'Content-Type: application/json' \
    -H 'anthropic-version: 2026-10-21' \
    --aws-sigv4 "aws:amz:$AWS_REGION:aws-external-anthropic" \
    --user "$AWS_ACCESS_KEY_ID:$AWS_SECRET_ACCESS_KEY" \
    -H "x-amz-security-token: $AWS_SESSION_TOKEN" \
    -H "anthropic-workspace-id: $ANTHROPIC_AWS_WORKSPACE_ID" \
    -d '{
          "external_user_details": {
            "account_status": "suspended"
          }
        }'
```

The path still ends in `/v1/user_profiles/` followed by the profile's `uprof_...` ID. This body sets the account status to suspended and leaves unsent fields as they are.